# From hand-written HTTP to the Anthropic Rust SDK: four habits translated

Developers who have called the Claude API with a general HTTP library bring habits with them. Here is how each one maps onto the Anthropic Rust SDK, which is in beta (minor releases before 1.0 can break compatibility).

**Looking at the status line and headers.** A normal call returns the typed body. Chain `with_response()` and that one call returns status, headers and body together:

```rust
let response = client.messages().create(params).with_response().await?;
println!("{} {:?}", response.status(), response.headers());
println!("{}", response.into_body().text());
```

When the status of every request matters, use middleware instead: code built with `middleware::from_fn()`, attached through `ClientBuilder::from_env().middleware(log)`, and run around each request, where it can read `response.status()`.

**Writing a paging loop.** List methods stop at one page unless you add `auto_pager()`, which requests later pages for you:

```rust
let mut models = client.models().list(ModelListParams::new()).auto_pager();
while let Some(model) = models.try_next().await? {
    println!("{}", model.id);
}
```

**Assembling a file upload.** An `Upload` value describes the file. Send it, then refer to the returned ID with a document block that goes in a message:

```rust
let upload = Upload::from_path("report.pdf")
    .await?
    .content_type("application/pdf");
let file = client.files().upload(upload).await?;
let document = DocumentBlockParam::from_file_id(&file.id);
```

Content held in memory starts from `Upload::from_bytes("Crabs walk sideways.", "notes.txt").content_type("text/plain")`, and the last two lines stay the same.

**Posting JSON to a path.** This habit survives for endpoints that have no SDK method. The path below is only an illustration, and the reply arrives as a JSON `Value`:

```rust
let body = json!({ "name": "my-widget" });
let widget: Value = client.post("/v1/widgets").json_body(&body).await?;
```